```
ModuleNotFoundError: No module named 'bedrock_agentcore.cli'
```

This Python error turned up while the Long-Horizon Coding Agent demo, built for AWS re:Invent 2025, was being deployed to a new AWS account. Its cause, as the project's `LEARNINGS.md` recorded it, was a command-line entrypoint that referred to a module missing from the installed package. The entrypoint in question was the `agentcore` CLI, which `pip install bedrock-agentcore` registered when it installed the SDK package.